**Am I right that `slack_grid_channel` in the Claude Tag channel data source uses Slack's native IDs in a nested block, unlike the levels that give `slch_` IDs?**

Yes. In the `anthropic_beta_claude_tag_slack_channel` data source of the Anthropic Terraform provider, `slack_grid_channel` is one of the settings levels that can appear under `sources.enabled` and `sources.environment_id`. It carries a nested, read-only `slack` block with Slack's own identifiers for the channel under another workspace. In `sources.enabled.slack_grid_channel.slack`, `channel_id` is Slack's identifier for the channel, starting with `C` or `G`, and `workspace_id` is Slack's identifier for the workspace the channel is in, starting with `T`. The `slack_channel` and `slack_parent_channel` levels under `sources.enabled` hold a `slack_channel_id` starting with `slch_` instead.